**Tidying the history can have a cost**

A developer cleaning up a Claude Messages API conversation with async tools might rewrite an old result that precedes a response containing a thinking block. They might reword the wait tool entry or insert it late. Following a compaction summary, they might remove or alter a call that hadn't finished by then, or the last result it had before the summary. Each of these changes, among others, can fail the prefix check of preserved thinking, with an outcome that differs by model.